**`Create` and `CreateStreaming` side by side**

The Anthropic C# SDK offers two ways to send a Messages request to the Claude API. They take the same input and differ in how the answer comes back.

| | `client.Messages.Create` | `client.Messages.CreateStreaming` |
| --- | --- | --- |
| Argument | `MessageCreateParams` | `MessageCreateParams` |
| C# construct | `await` | `await foreach` |
| Result | The full response | A sequence of chunks (`IAsyncEnumerable`) |
| When work can begin | After the whole response arrives | As each chunk arrives |

Both columns can share one request object:

```csharp
using System;
using Anthropic;
using Anthropic.Models.Messages;

AnthropicClient client = new();

MessageCreateParams parameters = new()
{
    MaxTokens = 1024,
    Messages = [new UserMessageParam { Content = "Explain how tides work" }],
    Model = Model.ClaudeOpus5_6,
};
```

`Create` suits a job that stores or post-processes a finished answer. The returned `Content` is made of blocks, and `TryPickText` singles out the ones that contain text:

```csharp
var message = await client.Messages.Create(parameters);

foreach (var block in message.Content)
{
    if (block.TryPickText(out var textBlock))
    {
        Console.WriteLine(textBlock.Text);
    }
}
```

`CreateStreaming` suits a program that should react while the response is still arriving. The loop body runs once per chunk:

```csharp
await foreach (var chunk in client.Messages.CreateStreaming(parameters))
{
    Console.WriteLine(chunk);
}
```

Moving from one column to the other leaves `MaxTokens`, `Messages` and `Model` untouched. Only the method name and the code that consumes the result change.